Anthropic's `k12-lesson-differentiation` skill, published in the GitHub repository anthropics/k12-teacher-skills, includes a science reference file with a template for the integrated teacher lesson plan. The plan's header carries the Performance Expectation (PE, the science standard) quoted verbatim, the grade, the duration in minutes, a one-sentence anchoring phenomenon and a line about learner needs:

```markdown
**PE:** [verbatim]  **Grade:** [X]  **Duration:** [X min]
**Anchoring Phenomenon:** [one sentence]
```

If the teacher specified learner needs, that line describes them. Otherwise it reads "UDL defaults applied — CER sentence supports and vocabulary support across all tiers." UDL means Universal Design for Learning, and CER means Claim / Evidence / Reasoning.